# Developer diary: a hackathon day with three Anthropic SDKs

**09:10.** Our demo has a PHP front end, a Go worker and a C# desktop tool. Each must reach Claude Opus 5.6, so I am proving one call per language with a 1024-token cap.

**09:40, PHP.** One Composer command pulled in the Packagist package and Guzzle 7: `composer require "anthropic-ai/sdk" "guzzlehttp/guzzle:^7"`. The file loads `require 'vendor/autoload.php';`, then imports `Anthropic\Client` and `Anthropic\Messages\Model`.

```php
$client = new Client();
$message = $client->messages->create(
    model: Model::CLAUDE_OPUS_5_6,
    maxTokens: 1024,
    messages: [['role' => 'user', 'content' => 'Hello, Claude']],
);
```

**10:30, Go.** Note to self: the module path is `github.com/anthropics/anthropic-sdk-go/v2`, version suffix included, for `go get` and for the import alike.

```go
client := anthropic.NewClient()
params := anthropic.MessageNewParams{
	Model:     anthropic.ModelClaudeOpus5_6,
	MaxTokens: 1024,
	Messages: []anthropic.MessageParam{
		anthropic.NewUserMessage(anthropic.NewTextBlock("Hello, Claude")),
	},
}
message, err := client.Messages.New(context.TODO(), params)
if err != nil {
	log.Fatal(err)
}
fmt.Println(message.Content)
```

The method is `New`, and I look at `err` ahead of the content.

**11:15, C#.** The NuGet package is simply `Anthropic`. The `using` lines are `Anthropic` and `Anthropic.Models.Messages`.

```csharp
var client = new AnthropicClient();
var message = await client.Messages.Create(new()
{
    Model = Model.ClaudeOpus5_6,
    MaxTokens = 1024,
    Messages = [new UserMessageParam { Content = "Hello, Claude" }]
});
```

**11:45.** I taped a card to the monitor with the three ways I wrote a user message today. PHP uses an array with `role` and `content` keys inside named arguments. Go nests a text block inside `NewUserMessage`. C# creates a `UserMessageParam` and awaits `Messages.Create`.